One hour is the default ceiling an issuer has for how long the authentication JWT of a Linked billing (beta) app on Claude Platform may live, and developers should have it expire quickly while staying inside whatever maximum their issuer has. A stolen copy works for the thief until expiry, so a brief validity shrinks that window. The JWT in question is the client assertion sent to `auth.claude.com`.